`client.beta.agents` and `client.beta.sessions` are the beta Managed Agents namespaces in three Anthropic SDKs: Python, TypeScript and Ruby. The first holds the API for agents, and the second holds the API for sessions. With `client` as the SDK client object, the spelling is the same in all three languages:

```
client.beta.agents
client.beta.sessions
```